# Code review: moving a shell guard to PreSkillShellCommand in Claude Code

The pull request removes `guard.sh` from the `PreToolUse` event and leaves this in `.claude/settings.json`, so that the script checks injected commands (shell commands that run while a skill loads):

```json
{
  "hooks": {
    "PreSkillShellCommand": [
      {
        "matcher": "Bash|PowerShell",
        "hooks": [
          { "type": "command", "command": "${CLAUDE_PROJECT_DIR}/.claude/hooks/guard.sh", "args": [], "onFailure": "block" }
        ]
      }
    ]
  }
}
```

According to the description, the script's responses are unchanged: `"ask"` for unfamiliar commands, `updatedInput` to add flags, and `continue: false` for destructive commands.

**Restore the `PreToolUse` entry.** In auto mode, an injected command that would need approval is skipped during loading, and Claude can run it afterward as a tool call. That call fires `PreToolUse` only, so with this change the guard would miss it.

**Keep `hookEventName` as `PreToolUse`.** This event accepts the `PreToolUse` response format, and a script shared by both events leaves that value alone. `PreSkillShellCommand` is an option only for a script dedicated to this event.

**`"ask"` won't prompt anyone here.** On this event, `permissionDecision: "ask"` and `"defer"` block exactly as `"deny"` does. The `updatedInput` branch has the same problem: the command is blocked instead of modified. Returning `"allow"` grants nothing either, since it behaves like exit 0 with no decision and another hook can still block.

**`continue: false` is broader than it looks.** The skill invocation fails with `Operation stopped by hook: <stopReason>`. Claude Code gathers every hook answer before running the first injected command, so even the skill's harmless commands never run. Confirm that this is intended.

**Check versions.** The event needs Claude Code v2.1.332 or later. Earlier versions run injected commands without calling the hook.